A SPIFFE workload written in neither Python nor Go, such as a Ruby or C# service, can still federate with the Claude API in three steps. First, it obtains a JWT-SVID (a signed JSON Web Token carrying its SPIFFE ID) from its runtime's SPIFFE Workload API client, or from the command `spire-agent api fetch jwt`. Second, it writes that token to a file. Third, it gives the Anthropic SDK the file's path in the environment variable `ANTHROPIC_IDENTITY_TOKEN_FILE`.